# Drawing the Boundaries of the mcp-tunnels Plugin: Three Comparisons

Anthropic's mcp-tunnels plugin connects Claude to a private MCP server through an Anthropic MCP tunnel, using the command `/create-docker-mcp-tunnel`.

**Covered by the plugin versus left to the official guides**

| Covered by the plugin | Left to "Deploy with Docker Compose" and "Deploy with Helm" |
|---|---|
| The manual-credentials, single-host, local-testing path | Hardened single-host deployment (non-root, read-only rootfs, dropped capabilities) |
| Eight steps: preflight, create the tunnel, certificates, register the CA, upstream, proxy config and Compose, start and verify, call it from Claude | Kubernetes deployment |
| Troubleshooting, plus the basics of token rotation and certificate renewal | Programmatic access via Workload Identity Federation |

The troubleshooting matrix addresses upstream IP validation, TLS handshake failures, the `tls.key` permission issue, the fact that config is not hot-reloaded, and the gotcha that `routes` must be a map.

**Always built versus optional**

The container stack includes mcp-proxy, Anthropic's proxy, and cloudflared, the tunnel agent. The hello-mcp container, a FastMCP sample server, is optional and appears only when the user has no MCP server to expose yet.

**Allowed off the host versus kept on it**

The certificate authority (CA) is registered in the Claude Console from a browser, often on a machine other than the one running the stack. In that case one file may leave the host: `<deployment-dir>/data/ca.crt`, a PEM of about 1 KB whose default location is `~/mcp-tunnel/data/ca.crt`. The key files `data/ca.key` and `data/tls.key` must never leave it.